OpenSSL 3, in a terminal that can reach each install, is the base tooling for replacing a Claude Enterprise MCP tunnel's certificate authority (CA). `helm upgrade` also needs the chart version and digest from your records, or a recovered digest. Unless a step says otherwise, Helm commands assume `values.yaml` and the name `mcp-tunnel`, which you swap for your own install name if it differs. Docker Compose commands run in the install's deployment directory. Argo CD and `kubectl apply` users, Kustomize included, follow the Helm instructions wherever their tool has none.